**Q: Our org already uses customer-managed encryption keys. Can we rely on `strict: true` to replace forced tool calls on Claude Mythos 5.2?**

No. In an organization with customer-managed encryption keys (CMEK), Claude Mythos 5.2 offers neither strict tool use nor JSON outputs. Those are the usual substitutes for forced `tool_choice` (`any` or `tool`), which `claude-mythos-5-2` answers with a 400 error, so a CMEK organization needs a different approach.

Leave `tool_choice` at `auto` and include an explicit instruction telling the model to call the tool. Then check the tool input in your own code before acting on it. Your validation step takes over the job that `strict: true` would otherwise do in a Messages API request.